**Separate Claude Code state for each repository's dev container**

*I work across several repos, and they all reuse the same volume for Claude Code's config in their dev containers. Can each project get its own?*

Yes. The repos share state because they mount a volume with the same source name, such as `claude-code-config`. Add the `${devcontainerId}` variable to that source name and each project's state is isolated. The reference dev container configuration in the `anthropics/claude-code` repository does this with `source=claude-code-config-${devcontainerId}`. For a `remoteUser` of `node`, the mount in `devcontainer.json` looks like this:

```json
"mounts": [
  "source=claude-code-config-${devcontainerId},target=/home/node/.claude,type=volume"
]
```

Keep `CLAUDE_CONFIG_DIR` in `containerEnv` set to the same target path so that `.claude.json` is stored in the volume too.